**Telling a new file from an overwrite in `Write` results (TypeScript Agent SDK)**

Checking for zero diff hunks is an unreliable way to detect a new file in the TypeScript Agent SDK. The `Write` tool also returns no hunks for a write that left the file unchanged, for a diff that timed out, and for an overwrite whose earlier content exceeded about 10 MB. The result's `type` field, which is `"create"` or `"update"`, names the kind of write directly. The hunk array in question is `structuredPatch` on `FileWriteOutput`.

```typescript
function isNewFile(output: { type: "create" | "update" }) {
  return output.type === "create";
}
```